An onboarding checklist at a comic book lettering app has a blank line labeled "which secret do we use for the bucket script?" The author assumed that the key already in everyone's environment would do.

Requests to the Admin API for customer-owned storage in Enterprise Frontier Safeguards (EFS, in beta) take a different credential: an access token with the `org:admin` scope, belonging to an account that has the admin role. The Anthropic SDKs read it from `ANTHROPIC_AUTH_TOKEN`. Setting that variable isn't sufficient while `ANTHROPIC_API_KEY` is also present, because an SDK that finds both sends the API key.

```bash
export ANTHROPIC_AUTH_TOKEN="<org:admin access token>"
unset ANTHROPIC_API_KEY
```

The `ant` CLI makes the same choice when both are set. The checklist should add that the token is short-lived, and that a 401 error calls for a new one.